**Q: We serve our plugin catalog from a web server rather than git. How do I make Claude Desktop accept only the exact catalog file we reviewed?**

Add `manifestSha256` to the marketplace entry. In Claude Desktop on 3P, this field applies to entries whose `source` is `"url"`, and it holds the hex SHA-256 of `marketplace.json`. Claude Desktop refuses a file with any other digest.

```json
{
  "source": "url",
  "url": "https://plugins.acme.example.com/claude/marketplace.json",
  "manifestSha256": "<hex SHA-256 of marketplace.json>"
}
```

Setting it pins the marketplace, which sets exactly which version devices get. When you edit `marketplace.json`, its digest changes, so update the entry to match. Don't confuse this field with `sha256`, which is listed inside `marketplace.json` for each plugin's zip archive.